**If I share a Claude artifact that talks to my connected apps, are my colleagues using my connection when they open it?**

Normally they aren't. With Enable artifact connectors on in a Claude Team or Enterprise organization (the setting that lets artifacts read from and write to connected apps), each user connects their own apps, and that holds in a shared artifact too.

Dashboards shared with live sharing, a Claude Data beta feature, are the exception. Such a dashboard shows results from the connection of the editor who shared it. If you're that editor, the results your colleagues see come from your connection.